**No timestamp in my prompt, so prompt building is off the suspect list for lost reasoning on Claude Fable 5.2, yes?**

A timestamp is one culprit among many. Preserved thinking on Claude Fable 5.2 means the Claude API matches each replayed `thinking` block against the `system` prompt and earlier messages, so any value computed per request in `system` or the first user message can differ next time. Besides date and time, look for:

- the working directory or git status
- an account or user line
- memory or instruction files re-read from disk
- feature flags
- model or client version strings
- a token or turn counter

A memory file is easy to overlook: the code that loads it never changes, but the file's contents can between two requests.